During code review, a team lead at a fitness company notices that a colleague's code for joining a live class sets the same group of video settings twice. The colleague explains that he copied it from the package's own front-page example, and the two wonder which documentation to believe.

The Zoom plugin in the anthropics/knowledge-work-plugins repository, a partner-built Claude plugin, covers this in its React Native Video SDK troubleshooting notes. The notes report that the package README includes a duplicated `videoOptions` block in its join example, and they file this under README duplication and quality issues. Their advice is to trust typed API references over README snippets when the two are inconsistent. For the review, that means comparing the copied join code against the typed API reference and following the reference wherever the README snippet differs from it.